# Questions and answers: accepting Claude Tag tokens at an authorization server

An authorization server connected through Claude Tag's Federated agent access receives Claude's signed identity token in a token exchange and returns its own credential. These are common questions from engineers who configure one.

**Can I configure the server straight from the IETF draft?**
Not where the two disagree. The token is based on the Workload Authorization Grant draft (draft-carleton-workload-authz-grant), but Claude Tag's identity token reference takes precedence for verifier settings.

**Which `typ` header will arrive?**
An authorization server gets either `oauth-wag+jwt` or `JWT`, depending on the organization, so accept both. Gateways, AWS, and Google Cloud receive `JWT`.

**Which signing algorithms belong on the allow list?**
Only ES256 belongs there. Refuse every other `alg`, including `none`.

**Where does the server get the public keys?**
The JSON Web Key Set is at `https://identity.anthropic.com/agents/jwks.json`. That address is also the `jwks_uri` in the OpenID Connect discovery document, `https://identity.anthropic.com/agents/.well-known/openid-configuration`.

**Does fetching those documents need a credential?**
No. Both are public and can be retrieved without authentication.

**Is a valid signature enough to issue a credential?**
It is not, because all Claude Tag organizations share one issuer. Check the `sub` or `tenant` claim as well.

**What happens when an admin removes the server from Federated agent access?**
Claude stops using it within about a minute, the same delay that applies to a removed cloud role. Removal does not cancel credentials already handed out: one from an earlier exchange remains valid with your server (or with AWS or Google Cloud, for cloud roles) until it expires.